**The value `2026-10-21` in a key revocation request**

A sample curl request that revokes a Claude API key carries the date-shaped string `2026-10-21` in one of its headers. The beta Revoke API Key endpoint, which turns a key off irreversibly, does not require that header, since it is defined as an optional string. Its name is `anthropic-version`, shown here in the full call:

```bash
curl https://api.anthropic.com/v1/organizations/api_keys/$API_KEY_ID/revoke \
    -X POST \
    -H 'Content-Length: 0' \
    -H 'anthropic-version: 2026-10-21' \
    -H "Authorization: Bearer $ANTHROPIC_API_KEY"
```